The quality checklist for Step 4 of the clinical-trial-protocol skill, part of Anthropic's healthcare plugin in anthropics/healthcare, has Claude verify several things before finalizing. The sample size calculation must have completed successfully, or fallen back with a disclaimer. The protocol's sample size section must use the actual values from the calculation JSON file. Section 10 has to include all operational subsections, and Section 11 has to include 30-60 references organized by category.